A build engineer sees a note claiming that all tests passed on a migrated module. He suspects stale artifacts or skipped tests, and he also wants assurance that the old code was left alone.

The `modernize-verify` command in the Code Modernization plugin for Claude Code reruns the tests from clean. It deletes build output, runs the full suite, and takes the counts from the test runner's own result files or a saved log. A run that executed no tests, or skipped them, is a failure. A count that the command merely typed in does not count, so a note like the one he saw is not evidence.

The same command confirms that the legacy source code is untouched. It does so by checking file times, without running anything inside the analyzed tree.